**Q: Added my MCP server to Claude Code as `docs`. How do I load one of its skills, and what will an error tell me?**

Enter `/docs:<skill>` at the Claude Code prompt, with the skill's name in place of `<skill>`. For a skill named `pdf`:

```
/docs:pdf
```

A failed check names one of three things: the size, the checksum, or the header. The checksum is the `digest` in your `skills/list` entry, and the header is the frontmatter. Claude uses a file only if you listed it and its bytes match, and the entry's `frontmatter` must have the same fields and values as `SKILL.md`. After a fix, restart your server, enter `/mcp`, select **docs**, and select **Reconnect**.